A people operations lead at a design agency, a non-lawyer, needs a short briefing for the agency's own executives about a finished investigation. She has heard that the tool stops non-lawyers to ask about attorney review, and she wonders whether that will happen here.

It will not, provided the document stays inside the company. The internal-investigation skill in the employment-legal plugin of Anthropic's claude-for-legal repository has a gate for content intended for an external response, such as a reply to an agency charge or demand letter. Internal memos, HR summaries and leadership briefings used only within the organization do not trip it.

The skill's privilege caveat still applies to her briefing: "Marking does not create privilege." Whether an output is privileged depends on whether the investigation is attorney-directed, the purpose for which documents are created, and how they are later used or disclosed.